**Should I convert notebooks and charts to `.txt` before a Claude Managed Agents agent works on them? That's what my old pipeline did.**

That preprocessing step isn't needed for those formats. The `read` tool in the prebuilt toolset `agent_toolset_20260401` reads files from the local filesystem, and it handles text, images, PDFs and Jupyter notebooks. An agent reviewing an experiment can open the notebook, a chart saved as an image and a PDF write-up with the same tool it uses for source code. Make sure `read` is enabled in the toolset; a bare `{ "type": "agent_toolset_20260401" }` enables it along with the other seven tools. `read` works on local files, so content at a URL calls for `web_fetch` instead.